**Q: New to Terraform here. My Managed Agents agent can consult an advisor model, and I'd like to output which model that is. Where do I find it?**

With the Anthropic Terraform provider's `anthropic_beta_agent` data source, read `multiagent.multiagent_20261001.advisor.enabled.model`. The `advisor` attribute says whether the session's primary thread can consult an advisor model, and its `enabled` block contains exactly one read-only attribute, `model` (String), holding the advisor model id.

```hcl
data "anthropic_beta_agent" "example" {
  agent_id = var.agent_id
}

output "advisor_model" {
  value = data.anthropic_beta_agent.example.multiagent.multiagent_20261001.advisor.enabled.model
}
```

The `agent_id` argument is required and identifies the agent to retrieve. Keep in mind that `multiagent` is null when the agent is single-threaded, so this path is not available for such an agent. The sibling block `advisor.disabled` has no attributes.